**Q: I'm new to research writing and noticed the S&P Global equity research tear sheet uses phrases like "CFO noted…" in its earnings bullets. Is that deliberate?**

A: Yes, it is an instruction in the template. The equity research reference of the S&P Global tear-sheet skill, in the anthropics/financial-services repository, says to attribute commentary in Recent Earnings Highlights to management, with phrasings such as "Management highlighted…" or "CFO noted…", rather than making declarative claims. A remark about cost structure is therefore presented as something management said instead of being asserted as fact. The skill's aim is for these bullets to feel like an earnings recap, not a press release summary.